**Keeping a loop's state and prompt in one file**

A looping Claude Code plugin has to remember which pass it is on, how many passes it may run, what ends the loop and what prompt to repeat. One file can hold all of this: frontmatter fields named `iteration`, `max_iterations` and `completion_promise`, followed by a markdown body that contains the task prompt. This is the layout of `.claude/ralph-loop.local.md`, used by the ralph-loop plugin, which the plugin-settings skill of the plugin-dev toolkit (anthropics/claude-plugins-official) presents as a real-world case of its settings pattern.

```markdown
---
iteration: 1
max_iterations: 10
completion_promise: "All tests passing and build successful"
---

Fix all the linting errors in the project.
Make sure tests pass after each fix.
```